**Q: Do the date parameters on `qbo_accounting_get_sales_by_product_summary` work?**

No. Trap 4 in the QuickBooks report traps file of Anthropic's Small Business plugin says this QuickBooks sales-by-product call accepts `startDate` and `endDate` and then discards them. It always returns year-to-date, and the payload carries `"period": "This Year"` even when the request asked for a quarter.

The file shows the same call made with two ranges: a quarter, 2026-04-01 to 2026-06-30, and a single month, 2026-01-01 to 2026-01-31. Each returned USD 36,587.65, 22 units and `period: "This Year"`. Its conclusion: "Identical to the cent. The parameters do nothing."